Quicker loops and iteration on an updated codebase are the benefits that Aaron Linsky, CTO - AI/ML at Bridgewater Associates, attributed in September 2023 to editing code in place. Analysts can decide whether to hand a change to Claude or make a simple one themselves, and Linsky said many other chat-style assistants don't offer this. The tool with this capability was Bridgewater's upcoming Investment Analyst Assistant, built with Claude on Amazon Bedrock.